**Q: Looking at the ecosystem tests for the Anthropic TypeScript SDK, I assumed some projects get picked up by both `--only node` and `--only non-node`. Do they?**

No, the two filters of `pnpm test:ecosystem` never overlap. `--only node` keeps the projects whose `project.json` sets `perNodeVersion`, the field that makes `--node-versions` repeat a project once per listed Node major. `--only non-node` keeps all the others. Together the two selections cover every project.

CI relies on this division. The workflow in `.github/workflows/ecosystem-tests.yml` splits the run into one `--only node` job for each Node major and a single `--only non-node` job.